**Restricting one tool only for certain repositories**

Tomás lets Claude Code open GitHub pull requests through an MCP server, a connection that gives Claude extra tools. He is happy for this to happen on his hobby projects, but he wants to be asked first when the repository belongs to his client, Acme. A rule covering the whole pull request tool would interrupt him on every project.

Claude Code 2.1.352 (December 17, 2026) added support in settings files for deny and ask rules that target one parameter of an MCP tool. The parameter and its pattern go in parentheses after the tool name:

```
mcp__github__create_pull_request(repo:acme*)
```

As an ask rule, this prompts him when the `repo` parameter matches `acme*`. As a deny rule, it blocks those calls. The release added this form for deny and ask rules.